The IT contractor for a small architecture studio is asked whether the partners should try Anthropic's new agent app. Her habit with any tool is to ask who has tried to break it, and whether anyone outside the maker was involved.

Anthropic says it runs adversarial tests on the security infrastructure of Claude Duet, the app in which Claude works as a proactive agent. An adversarial test is one in which the testers act as attackers. According to Anthropic, both red teams and an external firm penetration tested Claude Duet, so the testing included an outside party. Claude Duet is also covered by Anthropic's public bug bounty program. She can report those three points to the partners as Anthropic's own account: red teams, an external firm, and bug bounty coverage.